**Q: I had Claude Science clean my dataset and run the stats, and the output looks polished. Can I drop these numbers straight into my paper?**

Check them first. Claude Science adds scientific research tools to Claude, so Claude can clean data, write and run code, and make figures, but Claude can make mistakes while doing any of that. A tidy table or a finished-looking figure can still be wrong. Verify results before you rely on them in your research, in a publication, or in a decision. Two practical ways to start: ask Claude how a particular number or figure was made, and, after Claude has run code with Claude Science, run the Reviewer, which has Claude check its own work.